**Code review: streaming chat view with web search**

The change under review uses Claude for Foundation Models (Swift, beta, OS 27 betas) with a model that has `.webSearch(maxUses: 5)` in `serverTools:`, so searches run on Anthropic's infrastructure.

```swift
var text = ""
for try await partial in session.streamResponse(to: prompt) {
  text += partial.content
}
```

**Comment 1, blocking.** Appending duplicates text. Each element from `streamResponse(to:)` is a cumulative snapshot, so the view should replace its contents on every iteration.

**Comment 2, blocking.** The ticket asks for searches to appear inline while the answer streams, and this loop never looks for them. A response entry orders its segments as the model produced them. Prose sits in text segments, and each search, fetch or code run leaves an empty segment holding its place. Walk the snapshot's entries and ask the entry what each segment is:

```swift
for try await snapshot in session.streamResponse(to: prompt) {
  for case .response(let entry) in snapshot.transcriptEntries {
    for segment in entry.segments {
      if let activity = entry.claudeServerToolActivity(for: segment) {
        if case .webSearch(let search) = activity.content { print("Searched for \(search.query)") }
      } else if case .text(let text) = segment {
        print(text.content)
      }
    }
  }
}
```

The same inner loop works over `session.transcript`.

**Comment 3.** The search row needs a pending state. A call becomes visible the moment the model issues it, and its `outcome` is filled in only when the result arrives in that same response.

**Comment 4, optional.** No `domains:` filter is set, so search is `.unrestricted`, the default. If the feature should cover particular sites, `.allowing([...])` or `.blocking([...])` narrows it. `.webFetch` accepts the same filter and the same optional `maxUses`.